**Q: Do I have to strip Claude Fable 5.2's thinking blocks myself before handing the conversation to Claude Opus 5? And am I charged for them?**

No on both counts. Claude Opus 5 can't read thinking blocks produced by Claude Fable 5.2, and the API takes care of that: it drops them before the model receives them, the request succeeds, and the dropped blocks aren't billed.

What you lose is context. Every turn after the switch runs on Claude Opus 5 without Claude Fable 5.2's reasoning, and no error signals it. The opposite move has no such loss. Claude Fable 5.2 reads Claude Opus 5's blocks, so a conversation going from `claude-opus-5` onto `claude-fable-5-2` keeps its earlier reasoning.